A game studio on Claude Enterprise tidies up old prototype conversations with a script that calls the Compliance API's Delete chat endpoint. The developer then notices that small coded demos Claude built during those conversations still exist, and he suspects that the script failed silently.

The script worked as designed. Deleting a claude.ai chat leaves its code artifacts in place. That covers both the code artifacts that Claude created in the chat and those that a user created by sharing content from it.

Removing them takes a separate call. The Compliance API has a dedicated endpoint, Delete code artifact, for this purpose. His cleanup needs two parts: Delete chat for the conversation, and Delete code artifact for each artifact he wants gone. A `claude_chat_deleted` confirmation from the chat endpoint is no evidence that the code artifacts were removed.